The SSE event stream of a Claude Managed Agents session is the server-sent events channel on which a client receives the session's events, such as agent messages and tool calls. It has one limit that shapes client code: it delivers only events that occur after it is opened. Anything that happened in the session before that moment does not arrive on the stream. The order to follow is therefore called stream-first, with the stream opened before the user message is sent. In the Java SDK's beta namespace, the stream is opened with this call:

```java
client.beta().sessions().events().streamStreaming(session.id())
```